`block.thinking` and `block.text` are the two attributes that a Python program reads to print Claude's thinking summary and its answer from a Claude Messages API response. The first belongs to blocks whose `block.type` is `"thinking"`, and the second to blocks whose type is `"text"`. The summary is filled in when the request sets `display` to `"summarized"`. This example uses Claude Opus 5.6:

```python
client = anthropic.Anthropic()

response = client.messages.create(
    model="claude-opus-5-6",
    max_tokens=16000,
    thinking={"type": "adaptive", "display": "summarized"},
    messages=[{"role": "user", "content": "What is $75.00 plus 8% sales tax?"}],
)

for block in response.content:
    match block.type:
        case "thinking":
            print(f"Thinking: {block.thinking}\n")
        case "text":
            print(f"Answer: {block.text}")
```